`Add` and `List` on `client.Beta.Organization.Workspaces.Members` are beta methods of the Anthropic Go SDK that share the path /v1/organizations/workspaces/{workspace_id}/members. `Add` sends a POST to put a member into the workspace and returns a `*anthropic.BetaWorkspaceMember`. `List` sends a GET and returns `*pagination.Page[anthropic.BetaWorkspaceMember]`. Each takes the workspace ID as its string argument, followed by a params struct of its own.

```go
client.Beta.Organization.Workspaces.Members.Add(ctx context.Context, workspaceID string, body anthropic.BetaOrganizationWorkspaceMemberAddParams) (*anthropic.BetaWorkspaceMember, error)
client.Beta.Organization.Workspaces.Members.List(ctx context.Context, workspaceID string, query anthropic.BetaOrganizationWorkspaceMemberListParams) (*pagination.Page[anthropic.BetaWorkspaceMember], error)
```